**How to run Canva generation in the social-content-engine skill**

The social-content-engine skill belongs to Anthropic's small-business plugin, published in the GitHub repository anthropics/knowledge-work-plugins. It produces social post designs through Canva autofill, in which Canva fills a template's fields with supplied values. The skill's gotchas file gives Claude this order of work.

1. **Build the calendar and stop.** Claude shows the owner the calendar table. This approval step is Checkpoint 1, and Claude is told to wait for an explicit "looks good" before it opens a single Canva API call.
2. **Inventory every autofill field, slot by slot.** The asset manifest, which lists what each design needs, is built per slot and not as one row per design. If a template has more image slots than the brief has photos, Claude states the gap and offers three choices: reuse the same photo across all slots, have the owner send more photos, or pick a single-image template. Generation waits until the owner chooses.
3. **Upload any missing product images.**
4. **Confirm all field values with the owner.**
5. **Generate the designs in parallel,** with every field already populated. The mistake that the file warns against is firing all `POST /autofills` calls as soon as the calendar is built.
6. **Export and inspect.** Once a job succeeds, Claude exports each design to a permanent PNG with `POST /exports` or the `export-design` MCP tool. It looks at each PNG to confirm that the design holds real assets, and not Canva's default landscape, gray rectangles or lorem-ipsum text.
7. **Present.** The owner sees the designs only after that visual verification passes.